Omar's Claude apps gateway reaches Amazon Bedrock through a role in another account. The role's owner has just added an external ID requirement, and Omar would also like developers to stop sharing one AWS session.

Two optional keys in the upstream's `assume_role` block cover both, on a gateway running Claude Code v2.1.281 or later. The gateway sends `external_id` as the external ID on every `sts:AssumeRole` call. Omar sets it because the role's trust policy requires one, and a value made only of digits must be quoted. Setting `session_name` to `email` or `sub` gives each developer their own session. Left unset, every request uses one session named `claude-apps-gateway`.

```yaml
    assume_role:
      role_arn: arn:aws:iam::222222222222:role/claude-gateway-bedrock
      external_id: ${BEDROCK_ROLE_EXTERNAL_ID}
      session_name: email
```